An editor at a publishing house opened a manuscript and found dozens of changes that Claude for Word had applied without asking, because a colleague had switched off the confirmations. The IT admin, who runs the Claude for M365 add-ins through Vertex AI, wants every edit confirmed first.

The admin adds `permission_mode.accept_all_edits` to `disabled_features`, the configuration key that turns off individual features. Users are then kept in "Ask before edits". "Accept all edits" and "Skip all permissions" can't be turned on, and anyone already in either mode goes back to "Ask before edits".

The add-in keeps the mode saved on the device. That mode applies again for a user or a file that the setting doesn't cover, or after the slug is removed. Connector "Always allow" choices and Outlook's "Always allow mailbox search" are unaffected.